**`input_tokens` is not the prompt size**

`input_tokens` leaves out every token that was read from the prompt cache or written to it, so on a Claude API request with prompt caching it cannot stand in for the whole prompt. It covers only what follows the last cache breakpoint. The true figure adds the read count and the write count from the usage data:

```text
total_input_tokens = cache_read_input_tokens + cache_creation_input_tokens + input_tokens
```